**The shape of a contract review in Anthropic's Small Business plugin**

Anthropic's Small Business plugin, kept in the GitHub repository anthropics/knowledge-work-plugins, includes a skill named contract-review. Among the skill's reference examples is the file `flagged-summary-saas.md`, a worked sample of the output that the skill produces. It reviews a made-up subscription agreement from a software-as-a-service (SaaS) vendor on behalf of a small consulting firm that is about to sign. The request that starts it reads: "Review this SaaS agreement before I sign. We're a 12-person consulting firm."

The sample output has seven parts, in this order:

1. A short contract summary.
2. Red flags, which the firm should push back on before signing.
3. Yellow flags, which it should negotiate if possible.
4. Green key terms to note.
5. A negotiation playbook table.
6. A disclaimer that the review is not legal advice.
7. A note on an exported redline DOCX.

Every red or yellow flag follows the same pattern. The contract clause is quoted verbatim, the problem or concern is explained in plain terms for the business, and an "Ask for" line recommends a change. That recommendation usually comes with suggested replacement contract language.

The review closes with the words "This is not legal advice. For binding decisions, consult an attorney." After that, the example reports that a redlined DOCX was exported with the suggested changes marked in tracked-changes format. Its file name follows the pattern contract-review-redline-[date].docx, and in the sample it is `contract-review-redline-2026-05-01.docx`.